**Claude Data: An Overview**

Claude Data is the part of Claude that answers questions about a company's own numbers. A person connects a data warehouse or another app and asks a question in plain language. Claude then writes the queries and builds the result, which can be a dashboard, a data story, a narrated short video, or a letter.

The product was previously called Claude Dashboards. Dashboards made under that name keep working.

**Formats.** The dashboard is one of several things Claude Data can make. The other formats are:

- **Scrollyteller:** a scrolling story built from the numbers.
- **Visual short:** a short video that walks through the numbers.
- **Visual analysis:** a written summary of the numbers.

**How a chart gets its numbers.** For each chart, Claude writes a query for the data that chart needs and runs it against the connected data source. The query stays visible. Every chart shows it, together with the time its data was last refreshed, so a reader can see exactly what is being counted. When the query counts something other than what the person meant, the fix is to tell Claude what to change.

**Availability.** Claude Data is offered on the Pro, Max, Ultra, Team, and Enterprise plans. Two of its features are in beta. Certified queries are the official queries a data team has approved. Live sharing lets people in an organization see results that come from the sharer's connections. Because it runs on the sharer's access, recipients see those results even if they have no access to the source themselves.